`user`, `developer`, `billing`, `admin` and `claude_code_user` are the role names that a Console or API organization can filter on when listing its invites through the Claude API. They are passed in the `roles[]` query parameter of List Invites, `GET /v1/organizations/invites`, in the beta organization API. Claude Enterprise organizations use a different set. The call below finds invites with the `claude_code_user` role:

```bash
curl -G https://api.anthropic.com/v1/organizations/invites \
    -d 'roles[]=claude_code_user' \
    -H 'anthropic-version: 2026-10-21' \
    -H "Authorization: Bearer $ANTHROPIC_API_KEY"
```